**Question:** Our Owner is five minutes from archiving the compromised MCP tunnel in Claude Enterprise. Logs are saved. Any harm in tearing down the stack now to save time?

**Answer:** Yes, wait for the archive. If your tunnel stack goes down first, an attacker's tunnel client could be the only one left connected to the tunnel. Archiving closes the tunnel's connections, which is why it has to come first.

The moment the Owner confirms the tunnel is archived, run the stop commands for your install, Helm or Docker Compose, without further delay. Expect them to cut any calls that are open at that point.